**Why two refusals can be charged differently**

Consider two Claude API requests that are each refused by the first model and retried on another. In one, the model had begun writing when it declined, so that attempt costs money regardless of category. In the other, the model refused with nothing written, and the charge depends on whether the refusal falls in the billed categories; outside them it is free. The moment of the decline is the first thing to check under the pricing rules of server-side fallback (beta, header `server-side-fallback-2026-07-01`).